**Claude for legal teams and privileged work**

Anthropic's Claude for legal teams page describes the offering as built for privileged work and states three points. On Team and Enterprise plans, Anthropic doesn't train on customer content by default. On Enterprise, admins set how long that content is retained. A lawyer stays in charge of the work and the judgment. The page also directs readers to Anthropic's guidance on privilege and confidentiality.